**Q: Am I right that the browser `screenshot` tool in the beta Messages API has no region setting and simply grabs what's in the viewport?**

Yes. In Anthropic's beta Messages API, the `screenshot` browser tool captures the current browser viewport, and its input (`BetaBrowserScreenshotInput`) has one field only: an optional `tab_id`, a string or null. For a closer look at part of the viewport, the browser toolset has a separate `zoom` tool that takes a `region`. A complete `screenshot` block, with a placeholder `id` and no tab specified, looks like this:

```json
{
  "type": "tool_use",
  "id": "example_id_2",
  "name": "screenshot",
  "toolset_name": "browser",
  "input": {}
}
```